After the first directory sync into Claude Enterprise, Elena, an IT administrator, sees that a whole department of occasional users landed on the top seat tier. Nobody chose that, and she was expecting to place them by hand.

The result follows from how SCIM provisioning, the sync from the company's identity provider (IdP), assigns seats in Claude Enterprise. For SCIM-provisioned users, seat assignment happens automatically based on group mappings. When no group mapping is configured, users default to the highest-available seat tier, which matches what Elena found. The way to steer assignment is to create or repurpose IdP groups and enable group mappings. After clicking "Sync" under Directory sync (SCIM), she checks Organization settings → Organization and access to confirm that users landed on the correct seat type.